Usage counting in a sheet-music practice coach happens in a thin wrapper: it tallies each Claude request, then passes it to an ordinary transport, the object that actually sends HTTP traffic. During the upgrade to the `anthropic` Python SDK 1.x, the developer changed the wrapper's base class to the `httpx2` one but left this line alone:

```python
inner = httpx.HTTPTransport()
```

This is an easy miss. The 1.x SDK uses `httpx2`, the API-compatible fork of `httpx`. A wrapper that still delegates to a transport from the old package hands the SDK `httpx.Response` objects, even though the wrapper itself looks converted. The inner transport must be switched along with the outer class:

```python
import httpx2

inner = httpx2.HTTPTransport()
```

When reviewing such a wrapper for 1.x, the developer should follow the delegation chain to its end and confirm that the transport at the bottom also comes from `httpx2`.